A `pause_turn` loop for the Claude API repeats the continuation request for as long as the server-side tool loop keeps pausing. It reads `stop_reason` on every response, exits on any other value, and limits the number of continuations as a retry loop would. Every paused response stays in `messages`, in order. Since a continuation holds only new content, omitting an earlier paused response discards that work and can return a 400 error.